**Need a paste-ready command for the MCP tunnel's setup token Secret in Claude Enterprise. bash, please.**

This works in bash or zsh, for an install named `mcp-tunnel`:

```bash
kubectl -n mcp-tunnel delete secret tunnel-setup --ignore-not-found
(
  printf 'Setup token: '; read -rs TOKEN; echo
  [ -n "$TOKEN" ] && printf %s "$TOKEN" |
    kubectl -n mcp-tunnel create secret generic tunnel-setup \
      --from-file=setup-token=/dev/stdin
)
```

The first line removes any earlier `tunnel-setup` Secret. Paste the token when the prompt appears; `read -rs TOKEN` captures it, and the `[ -n "$TOKEN" ]` test means nothing gets created from an empty entry. The token is piped in under the key `setup-token`. On success, `kubectl` prints `secret/tunnel-setup created`. If your install has another name, use it as the namespace.